Grace, a mobile developer, wants her phone to buzz when a long Claude Code task needs her, but she can't enable that in `/config`. She has `CLAUDE_CODE_DISABLE_FEATURE_FLAGS` set, so Claude Code doesn't fetch the flags from Anthropic that switch some features on.

Mobile push notifications are one of the features that need that fetch. In the same state, Grace also can't do the following:

- Have `claude --cloud` upload her local repository
- Use computer use from the CLI
- Archive a session from the session picker
- Save an auto-compact window for cloud sessions from the terminal or VS Code
- Turn on the You should know mod
- Use channels
- Use the effort level keyboard shortcuts with a Claude subscription or Anthropic API key

To get notifications, she has to start Claude Code with fetching on again.